Getting `/copy` to work in iTerm2, even from tmux, involves the setting "Applications in terminal may access clipboard", and since Claude Code 2.1.121 the `/terminal-setup` command enables it. Checking token usage in VS Code brings up a native dialog from that version on, opened with `/context`. For locating one skill in a long list, the release added a search box that filters as the user types, found in `/skills`.